The number of connections that Claude Code's self-hosted Agent Proxy serves at the same time tops out at 1024. Giving the proxy's runtime a memory limit adds a second rule: no more than one connection per 4 MiB of that limit. A limit of `2GiB` is 2048 MiB, which allows 512 connections. No memory limit is configured by default; it comes from the environment variable `GOMEMLIMIT`.

```bash
# 2048 MiB / 4 MiB = 512 connections
export GOMEMLIMIT=2GiB
```